**My dashboard shows a connector as live whenever its Connector Request has `status: "approved"`. Is that a safe reading?**

It isn't. In the Claude Admin API's Connectors API (beta, Claude Enterprise organizations only), `status` on a Connector Request reports the members' requests, not whether the connector is enabled now. It is `pending` while any member is waiting for a decision. Otherwise it shows the most recent decision, `approved` or `denied`, whether that decision was made through the API or in claude.ai. A request can therefore read `approved` after the organization has removed the connector. To see whether the organization currently has a Connector for the listing, look at `connector_id`, which is null while it has none.